The owner of a bike repair shop wants a short clip in which a person on screen talks about his tune-up service. He has chosen a spoken video but hasn't written any lines, and he assumes a description of the action will be enough.

According to the QuickDesign CLI skill (the `quickdesign` skill in anthropics/claude-plugins-community), it won't be. For spoken video, Claude must never start generation without quoted speech in the prompt. The skill warns that a generic action prompt with no quoted speech yields either silent video or model-babbled phonemes, and the credits are wasted. Since the shop owner supplied no script, Claude drafts 4-12 seconds of dialogue that fits his brief, shows it in the plan summary presented before generation, and then proceeds with those words quoted in the prompt.